**I've always assumed that if a government agency simply asks, Anthropic hands over whatever it has on me. Am I wrong?**

That assumption doesn't match Anthropic's policy. A government request alone is not enough: Anthropic does not disclose information about customers or end users of its services except in accordance with valid legal process, such as a validly issued subpoena or warrant. The stated exception concerns emergencies. If Anthropic believes there is an emergency that may result in imminent physical harm or death, and that providing the information without delay may avert it, Anthropic will make an exception to the legal-process requirement.